`ANTHROPIC_AUTH_TOKEN` holds your operator service account's access token in this cURL call to the Claude API unlink endpoint, part of Linked billing (Claude Platform OAuth, beta). The path names the customer's user profile, and `oauth_app_id` is your app's client ID. The call ends every connection of your app on that profile.

```bash
curl https://api.anthropic.com/v1/user_profiles/uprof_01HV9Z/unlink \
  -H "authorization: Bearer $ANTHROPIC_AUTH_TOKEN" \
  -H "anthropic-version: 2026-10-21" \
  -H "anthropic-beta: user-profiles-search-2026-08-30" \
  -H "content-type: application/json" \
  -d '{"oauth_app_id": "clid_01ABcDeFgHiJkLmNoPqRsTuV"}'
```